Replit created a meta-agent, meaning an agent that builds other AI agents and automations from natural-language descriptions. Some users of Replit Agent 4 describe a workflow in plain English and watch it produce, for example, a Slack bot that queries GitHub or a daily digest pulling tasks from Linear. Anthropic's Replit case study also notes that marketing teams build custom analytics dashboards on the platform and sales operations teams create CRM integrations.